**Does ZDR only work with certain Claude models, or with whichever one I pick in the terminal?**

Zero Data Retention (ZDR) applies to every model that is available to your ZDR organization. What it covers is model inference calls made through Claude Code on Claude for Enterprise: the prompts you send from your terminal and the responses Claude generates are not retained by Anthropic, except where needed to comply with law or combat misuse.

Availability is the catch, because some models require data retention by default. Claude Fable 5.2, Fable 5.1, and Fable 5 are such models, called Covered Models, and whether a ZDR organization can use them is governed by the Covered Models policies, not by Claude Code.